**We just opened comments on our recipe site and spam is pouring in. Where should I start reading?**

*Solo developer, first time touching the Claude API. I honestly don't know what this problem is called, so I don't know what to search for.*

The term to search for is content moderation, and Claude Platform has a use-case guide under that name. It covers techniques and best practices for using Claude to perform content filtering, along with content moderation in general. Deciding which comments stay off your recipe pages is a filtering task, so it falls within that scope.

You will find it among Anthropic's five in-depth production guides, next to ticket routing, customer support agents, legal summarization, and commerce agents.